**Q: Just found the scheduling feature in Claude Cowork and I'm drawing a blank. What do people actually schedule?**

Scheduled tasks in Claude Cowork run a saved prompt on a recurring basis, and five uses come up often. A daily briefing summarizes Slack messages, emails, or calendar events from the past 24 hours. Weekly reports compile data from Google Drive, spreadsheets, or connected tools into a formatted summary. Recurring research keeps track of topics, competitors, or industry news on a regular cadence. File organization means periodically sorting, cleaning up, or processing files in a designated folder. Finally, team updates turn data from project management tools into status updates or standup summaries.